Rosa runs marketing for a small chain of garden centres. Her website numbers live in Google's analytics tool, and she wants help from Claude with several recurring jobs: checking the setup, explaining sudden dips, and writing up results for the owners.

Google Analytics Skills by PaidSync.ai, a plugin in the Claude marketplace, is built for this work. It provides skills for Google Analytics 4, usually shortened to GA4. According to its listing, they cover a property audit, a key events check, traffic drop diagnosis, paid traffic quality and a results recap. The plugin also offers tracking fixes in four named areas: key events, custom dimensions, data retention and the Google Ads link.

Rosa can get it from its page on claude.com, where the "Add to Claude" button opens in a new tab.